A risk manager at a construction firm is looking ahead to inheriting an acquired company's contracts. She wants three things for each one: how a disagreement gets settled, what cover must be kept in place, and who may inspect whose records.

The "M&A Diligence — Standard" schema has a `classify` column for each. It comes from the tabular-review skill of the corporate-legal plugin in Anthropic's claude-for-legal repository, and each column offers a fixed list of answers.

- `dispute_resolution` asks "How are disputes resolved?" with the options litigation, arbitration_binding, arbitration_nonbinding, mediation_first and silent.
- `insurance_requirements` asks "What insurance must be maintained?" with the options none, general_liability, professional_liability, cyber, workers_comp and umbrella.
- `audit_rights` asks "Does either party have audit rights?" with the options none, counterparty_may_audit_target, target_may_audit_counterparty and mutual.

The completed table, like every output of the plugin, is a draft for an attorney to review.